**Questions about cost in an eval hill-climbing report**

Eval hill-climbing (`/claude-api hillclimb`) reruns a fixed eval on a Claude-powered app after each change. Every run writes one row per case and repetition to `results.jsonl`.

*Does the eval runner calculate dollars?*
No. The runner computes no cost. `cost_usd` is derived from each row's `model` × `usage`, and `judge_model` × `judge_usage` is added when the row has those keys.

*Why must `model` come from the API response?*
The rate applied to a row follows that row's `model` value. Recording the value from the response instead of from config means a model swap cannot carry a stale rate.

*Who does the arithmetic?*
The full report viewer does it when that viewer is on disk. Without it, `cost_usd` has to be computed row by row at reporting time from current model prices. A cache write costs 1.25× the input rate, while the price of a cache read differs by model.

*How are rates for a custom model supplied?*
The `prices` key in `_state.json`, the loop's state and report config file, maps a model name to its input and output rates. The neighboring `perf_fields` list gives each performance column an `id`, a `label` and a `unit`:

```json
{ "perf_fields": [
    {"id": "cost_usd",  "label": "Cost",    "unit": "$"},
    {"id": "latency_s", "label": "Latency", "unit": "s"}
  ],
  "prices": { "my-custom-model": {"in": 2.0, "out": 8.0} } }
```

*Can token counts go under any key?*
They cannot. The report adapter reads perf keys by exact name, so the row needs `"usage": {"input_tokens": 1200, "output_tokens": 480}` spelled that way, and the same holds for `latency_s`, `tool_calls` and `web_searches`. The leniency applies to the case identifier, where `id` or `case_id` can stand in for `prompt_id`.